A news-summary product on the Claude API is tuned for one wait, with a limit set on a second wait so that it can't slide too far. The developer has three disappointing experiments. The first pushed summary quality well under the bar, the second broke the limit on the second wait by a wide margin, and the third slowed the very thing it was meant to speed up. He asks which deserve another try.

In a measured latency search, where each change is measured alone against the current setup, all three get the status **dropped**. A change is dropped when it fails the quality bar or the second-wait limit by more than the noise, or when it made its target measurably worse. He writes a one-line reason for each. A change whose quality lands within the noise of the bar is marked "can't tell" instead.